The Model Context Protocol (MCP) is how data teams connect Claude to an investment firm's systems, according to Anthropic's guide "The AI investment firm." Under this arrangement, each agent gets only the access that its task needs. The guide also says that new systems are designed so that an agent can work with them as easily as a person can.